**Scope of Claude's weekly limits**

Weekly limits are one of the two types of usage limits on paid Claude plans, alongside the five-hour session limit. They apply across all models, so usage with any Claude model counts toward them. In addition, some plans have a separate weekly limit for Fable. That Fable limit exists only on some plans, not on every paid plan.